**Claude Opus 5 progress updates adjust in both directions**

Progress updates, the messages Claude Opus 5 shows a user while it works on an agentic task, respond to a single lever: an explicit description in the prompt. To get less narration, describe the cadence and shape wanted. To get more, or to get a different style, spell out what updates should look like and include examples. Positive examples of the desired communication style tend to be more effective than instructions about what not to do.